A span for every Claude API request, delivered to OpenTelemetry, is available from the beta Anthropic Rust SDK under two conditions. Your application registers an OpenTelemetry tracer provider, which is where the SDK sends the spans, and the crate is built with the matching Cargo feature switched on. That feature is named `opentelemetry-0_33`, and this command adds it:

```bash
cargo add anthropic --features opentelemetry-0_33
```